Ingrid's team ships everything on Cloudflare. A colleague handed her a research agent written in Python and packaged as a container, and her first thought was that it would have to be rewritten before it could join the rest of the stack.

It can stay as it is. The Claude Agent SDK research agent from the Claude Cookbook's "Hosting your agent" notebook deploys to Cloudflare Containers with the same `hosting/Dockerfile` used for Docker, Modal and Kubernetes. Ingrid points `wrangler.toml` at `hosting/Dockerfile` and defines a container class:

```js
// wrangler.toml points at hosting/Dockerfile
export class Agent extends Container { defaultPort = 8000 }
```

The value `defaultPort = 8000` matches the port on which the agent is exposed, and she gets a URL. For persistence of sessions, the saved conversations that can be resumed later, she mounts something at `/data`.